**Compacting a conversation that contains async results**

A long Claude Messages API conversation with async tools can still be compacted, but only one of two similar-sounding mechanisms works. Compaction on demand, which uses `compaction`, is rejected with a 400 error once a running or late result from an async call is in `messages`, and waiting for all calls to finish doesn't lift the restriction. The supported route is compaction at a token threshold, a separate mechanism configured through the `compact_20260112` edit.